**Does the Claude marketplace tag the Kahoot! plugin for workplace use as well as school use? I assumed it did.**

It does. Among the category tags on the Kahoot! plugin's listing in the Claude marketplace are Employee Training and Team Meeting, alongside Education and Test Prep. The listing carries ten tags in all, in this order: Quiz Maker, Interactive Quiz, Formative Assessment, Employee Training, Engagement, Education, Study Tools, Trivia, Team Meeting, and Test Prep. Two of them, Quiz Maker and Interactive Quiz, mention quizzes by name.